Test users, credentials and test cards are grouped under a single skill in the Mercado Pago plugin for Claude Code. A developer preparing to try out a Mercado Pago integration would look there for those three things, since the plugin divides its work among four skills with one agent routing between them. In the plugin's Claude marketplace listing, the skill with this test-preparation scope is named `mp-test-setup`.